**Q: I'm new here. Our workspace Owner says she added our company's tool to Claude, so I figured it would just work for everyone. Do I need to do anything?**

You do. On Team and Enterprise plans, an Owner adding a custom connector (a link between Claude and a remote MCP server) makes it available to the organization, but each member connects to it individually. To set it up for yourself:

1. Go to the connectors page.
2. Find the custom connector your Owner added. It usually has a "Custom" label.
3. Click "Connect" to authenticate and start using it with Claude.

If nothing in the list says "Custom," check for a known service's name: a connector whose URL domain matches a Connectors Directory listing shows that service's branding instead.